**Where `"federation_rule"` appears in a Claude API response**

The string `"federation_rule"` shows up in the example response for updating a federation rule in the Claude API, where it labels the kind of object that came back. It is the value of the top-level `type` field on the `FederationRule` object, which binds an external OIDC identity to Anthropic. The endpoint that returns this object is Update Federation Rule, called as `POST /v1/organizations/federation_rules/{federation_rule_id}` with an `org:admin` OAuth access token rather than an Admin API key.